**Intuit's QuickBooks and Accountant Suite plugins for Claude**

The QuickBooks and Accountant Suite plugins are Intuit's plugins for Claude. With them, businesses and accountants can manage their books inside Claude, and they can review changes before those changes are saved. The Claude Resources page presents the plugins among its small business items, under the title "Bringing QuickBooks Financial Platform into Claude."